After locking down network access for a recipe-planning agent, a developer finds that its web searches come back with nothing. The environment permits no hosts at all.

In Claude Managed Agents (beta), an environment with `limited` networking applies its `allowed_hosts` list to `web_search` and `web_fetch` too. With no entries, neither tool returns a page or a result. A tool lacking a domain list of its own returns content only from hosts in `allowed_hosts`. The developer adds the recipe host in Python:

```python
environment = client.beta.environments.create(
    name="recipe-agent",
    config={
        "type": "cloud",
        "networking": {
            "type": "limited",
            "allowed_hosts": ["recipes.example.com"],
        },
    },
)
```

That host is now open to sandbox code as well, and `allowed_domains` should still be set on each tool. An `unrestricted` environment or a self-hosted sandbox places no limit on the web tools.